**Q: If the sandbox runs on my own hardware, does that make Claude Managed Agents with memory stores a zero-data-retention setup automatically?**

No, self-hosting alone doesn't do that. Claude Managed Agents, memory stores in self-hosted sandboxes included, is not eligible for zero data retention (ZDR). There is one exception: self-hosted Managed Agents under Legacy ZDR.

Sessions are stateful resources, and a session's transcript persists until you delete it. If you want a transcript gone, deleting it is an action that you take. Memory stores in self-hosted sandboxes are in beta on the Claude API, under the header `managed-agents-2026-04-01`.